# What `allow` and `deny` Do: Prompts, Tool Calls and Files Compared

One JSON shape answers every kind of request that Inference hooks send, but its effect depends on what was being checked. Inference hooks are available only to Claude Enterprise organizations. Each request to the organization's AI security server is a frame about a prompt, about tool calls in a response, or, with file checks on, about an uploaded file.

The server always replies with HTTP 200 and a body whose required `action` is `"allow"` or `"deny"`:

```json
{
  "action": "deny",
  "deny_reason": "Your organization's policy does not allow this action."
}
```

| Frame | On `allow` | On `deny` |
| --- | --- | --- |
| Prompt | Inference proceeds. | Inference is rejected. |
| Tool call | The tool calls run and the response continues. | All of the tool calls are stopped, and the response ends with the same error as a denied prompt. |
| File | The file proceeds. | That upload is refused. Anthropic neither stores the file nor passes that copy to Claude. |

Two of these denials have limits. A tool call deny cannot retract text that was delivered before the first tool call, so the user keeps whatever had already arrived. A file deny might not stop text that the app reads itself and sends with the message.

The explanation also travels differently. `deny_reason`, a string or null that is truncated beyond 500 characters, is shown to the end user on a deny, and the error for a denied tool call frame includes it. After a file deny it might not reach the member, so it cannot be the only way people learn the upload policy. Sending it with `allow` has no effect.